**Rolling buffer for screenshots**

A rolling buffer keeps only the N most recent screenshots in a computer use agent's conversation and drops the rest. Anthropic's "Best practices for computer and browser use with Claude" (May 13, 2026) calls it the simplest way to keep token counts bounded. Before each API call, the developer's code walks the message array and swaps older image blocks for a short placeholder, such as a text block reading "[Image omitted]".